**Q: My skill supports several frameworks. My plan is to leave the shared workflow and the advice on choosing in SKILL.md and push the per-framework detail elsewhere. Sound?**

That plan matches the key principle of progressive disclosure, the practice of loading skill content only as it's needed, in the skill-creator skill from Anthropic's financial-services repository. When a skill supports multiple variations, frameworks or options, the guide says to keep only the core workflow and selection guidance in SKILL.md. Variant-specific details, which it lists as patterns, examples and configuration, move into separate reference files. Its cloud-deploy example follows this shape: SKILL.md carries the workflow and provider selection, while aws.md, gcp.md and azure.md hold each provider's deployment patterns.